**Q: If a vendor shorted my order, my understanding is that Claude writes the email to them but waits for my okay. Is that how the ap-processor skill in Anthropic's small-business plugin is set up?**

Yes. For exceptions that the vendor must answer, the skill tells Claude to draft the vendor-facing message, and that message does not send without approval. The vendor bucket covers quantity shorts, missing invoices and charges for undelivered goods, so a shorted order falls into it. A separate question is what happens when the disputed bill is tied to an upcoming payment. The skill's `payment_run.md` reference file covers how disputes interact with a scheduled payment.